**`EnterWorktree` confirmation in Claude Code**

`EnterWorktree` enters a git worktree in Claude Code. Version 2.1.206, released July 9, 2026, made it ask for confirmation first whenever the worktree lies outside the project's `.claude/worktrees/` directory. A later release, 2.1.361 (January 6, 2027), added a "don't ask again" option to the terminal prompt for entering a worktree outside that directory.